Anything that all server instances should share belongs outside the function that creates them, and Anthropic's mcp-builder example for MCP (Model Context Protocol) TypeScript SDK v2 places its upstream API client at module scope for that reason. Instances are created repeatedly: one for each stdio connection under `serveStdio`, and one for each HTTP request under `createMcpHandler`. Both receive the same function as their argument:

```typescript
const handler = createMcpHandler(createServer); // per HTTP request
serveStdio(createServer);                       // per connection
```

That function, which constructs an `McpServer` and registers its tools, is the server factory `createServer`.